**Briefing: MCP as Anthropic described it on April 22, 2026**

This briefing separates what was in use, what was measured, what was unfinished and what was argued in Anthropic's post "Building agents that reach production systems with MCP." MCP is the Model Context Protocol, which connects agents (clients) to servers that expose tools and data. A skill is procedural knowledge about using such tools.

**In use.** Providers were increasingly publishing a skill together with their MCP server. An agent then gets two things: the raw capabilities, and an opinionated playbook for using them well. Canva, Notion and Sentry were among those doing so in Claude, and each listed its skill beside its connector in Anthropic's web directory.

**Measured.** Programmatic tool calling, a client pattern that processes tool results in a code-execution sandbox, cut token usage by roughly 37% on complex multi-step workflows in Anthropic's testing.

**In progress.** The MCP community was actively working on an extension that delivers skills directly from servers. Its purpose is to make the skill-and-server pairing portable across every client. The client would pick up the relevant expertise automatically, and that expertise would be versioned with the API it depends on.

**Expected.** Anthropic anticipated broad adoption of server-delivered skills as the extension stabilizes.

**Argued.** Anthropic held that MCP becomes the critical layer as production agents move to the cloud, and that it compounds. A remote server could already reach every compatible client in any deployment environment, with auth, interactivity and rich semantics left to the protocol. Further client adoption of the spec, and further extensions to it, make an existing server more capable with no new release from its builder.